A FLOOR stop in `/math-proof:siege` happens when too few of a round's queries come back answered or partial after the re-run. The math-proof plugin's skill has Claude tell the user three things at that point: the likeliest cause is a usage limit or an outage that cut the workers off, the run's files are intact, and giving the same `/math-proof:siege` line again in the same directory resumes the run once the cause has cleared.